**I thought the Atlan plugin for Claude Code had nothing for data quality, so any checks would have to be built elsewhere. True?**

That belief is mistaken. Data quality rules are one of the core capabilities of the Atlan plugin for Claude Code, and the plugin can create them, schedule them and manage them. You describe the rule in natural language from within Claude Code. One example prompt from the plugin's marketplace listing is "Create a data quality rule to check for null values in the email column".